**Odd one: I took the 20 lowest-scoring cases from my Claude eval as a train set, re-ran them with the prompt untouched, and they scored better. How?**

That is regression to the mean. Selecting on low baseline scores collects cases that were partly unlucky, so they "improve" on a re-run by chance alone. During tuning, that drift would look like progress.

Hand-picking the worst cases has a second cost. In a hillclimb (rounds of prompt changes guided by the score), the analyzer that reads train results and proposes fixes only ever sees pathological cases. Its fixes then target the tail rather than the whole population.

Avoid both problems by drawing the train/test split at random, stratified by `tags[0]` (each case's first tag).